**When every checked tool call was denied in a long Claude Code conversation**

A conversation that outgrew what the safety check could handle used to leave Claude Code denying each tool call that went through the check. Compaction replaced those denials on October 16, 2026, in version 2.1.302: the overlong conversation gets compacted instead. This improvement was specific to auto mode running with the server-side classifier.